Both kinds of Claude API compaction, each in beta, can leave recent turns word for word while Claude summarizes on the server. Compaction on demand does so with an option that keeps the last few turns and limits the summary to the older ones. Compaction at a token threshold reaches the result another way: the developer pauses after compaction and reinserts the recent turns.